Version numbers do not belong in the name of an MCP server, and the name should be one that can be worked out easily from the task description. It should also stay general while still describing the service that the server integrates, as `slack_mcp` does for Slack. This guidance comes from the server naming conventions in Anthropic's MCP server best practices reference, part of the mcp-builder skill in the anthropics/skills GitHub repository.